**Questions and answers: controlling what Claude Code has available when it runs from your code**

*Does `claude -p` start with a clean slate?*
No. The `-p` flag (short for `--print`) puts Claude Code in headless mode, running it as a one-shot command without an interactive UI, yet by itself it loads what an interactive session would load. That includes hooks, skills, plugins, MCP servers and the CLAUDE.md file.

*How do I skip that context?*
Add the `--bare` flag. It turns off auto-discovery of hooks, skills, plugins, MCP servers and the CLAUDE.md file:

```bash
claude -p "summarize the changes in this diff" --bare
```

*What can Claude still use under `--bare`?*
It keeps the Bash, file read and file edit tools, plus whatever you pass in with a flag like `--settings` or `--mcp-config`.

*When is that worthwhile?*
It is built for CI that needs the same setup on every machine. Faster startup is a second benefit.

*Will my subscription login work with `--bare`?*
Bare mode does not use it. `ANTHROPIC_API_KEY` needs to be set before the command runs.

*How do I control what Claude can do from a TypeScript or Python application?*
Use the Agent SDK, the library that embeds Claude Code in applications written in those two languages. In both, you call the `query` function with a prompt and options. The `allowedTools` option controls what Claude can do, and other options include a system prompt and a permission mode. These are the same primitives that the Claude Code CLI offers.

*How does the application receive results from the Agent SDK?*
Claude streams messages back. Your code iterates over them and deals with them in whatever way the app requires.